**Looking for a concurrency switch in a citation checker**

For an academic publisher, an agent verifies a manuscript's references by opening each journal page. A single turn can hold several browser calls, and the developer sees them execute in sequence. She searches the constructor options for a way to fire them together.

No such option exists. Calls on one browser toolset or one computer toolset run one at a time, and this can't be turned off. The rule holds in both the Python and TypeScript SDKs, where the toolsets are in beta.

The tool runner, the SDK helper that runs the agentic loop, does have a timing setting. With streaming on, `run_tools_eagerly=True` (TypeScript: `runToolsEagerly: true`) lets a call start before the response ends. It moves the start earlier, and the toolset's calls still run in sequence. Time estimates for a manuscript should assume one browser action after another on each toolset instance.